**Q: I have PEM files for our mTLS gateway. How do Claude Desktop on 3P sessions find them on a Mac?**

Put their absolute paths in `env` in Claude Code managed settings, since sessions in Claude Desktop on third-party (3P) run on Claude Code. On macOS the file is `/Library/Application Support/ClaudeCode/managed-settings.json`:

```json
{
  "env": {
    "CLAUDE_CODE_CLIENT_CERT": "/path/to/client-cert.pem",
    "CLAUDE_CODE_CLIENT_KEY": "/path/to/client-key.pem"
  },
  "parentSettingsBehavior": "merge"
}
```

The paths apply to every user of the device. Pay attention to `parentSettingsBehavior`. If these are the device's first managed settings, include it, or they can replace Claude Desktop's policy, including the sandbox. If the device already has managed settings, leave that key as it is.